Reviewing a colleague's draft, a research editor notices that the chief executive's profile lists degrees but no results, while the finance chief's lists results but no background. He wants every leader described on the same terms.

The Management & Ownership part of the initiation report template in Anthropic's initiating-coverage skill (equity-research plugin, anthropics/financial-services repository) calls for a bio of each key executive in one fixed shape:

```
[Name] - [Title]
[Bio paragraph including:
- Current role and responsibilities
- Prior experience and track record
- Key accomplishments at company
- Education/credentials]
```

Each profile starts with a name and title line and then covers all four items in a paragraph. The editor can check both drafts against the list: the chief executive's needs accomplishments at the company, and the finance chief's needs prior experience and education or credentials.